**Choose file in the Add certificate window**

**Choose file** uploads a CA certificate in the modal window opened by **Add certificate**, under **Certificates** on an MCP tunnel's detail page in the Claude Console. It accepts `.pem`, `.crt` and `.cer` files, so `data/ca.crt` from the manual install of MCP tunnels on Claude Platform (research preview) can be uploaded directly. Pasting is the alternative, using the output of this command:

```bash
cat data/ca.crt
```

Once a certificate is registered, the **Needs certificate** badge next to the tunnel's name disappears.